**Fast mode on Vertex AI with Claude Opus 5.5: possible? If not, AWS?**

Neither. Google Cloud Vertex AI has fast mode, but only for Claude Fable 5.2 and Claude Mythos 5.2, plus Claude Opus 5.6 if the Fast Mode docs page lists it there. Claude Opus 5.5 is not among them.

The AWS options have no fast mode at all: it is unsupported on both Claude Platform on AWS and Amazon Bedrock. The first-party Claude API and Microsoft Foundry do offer it, and Claude Opus 5.5 has it on both (on Foundry, hosted on Azure only).

Upgrading to Claude Opus 5.6 is not a safe workaround. Treat that model as having no fast mode unless the Fast Mode page lists it.